**Timeline of one head under the pr-review-crew hard gate**

The hard gate (`gate.yml`) of `pr-review-crew`, a quickstart in Anthropic's claude-quickstarts repository, lets a repository's own GitHub App set `review-crew / people`, the check that counts human approvals. A head is the commit of the pull request being reviewed.

**A new head is pushed.** Approvals given to the previous head stop counting. The check waits, since the required number is taken from the crew's mark (the check run `review-crew / mark`) for the current head.

**The review run starts.** The gate runs from the default branch while the check is waiting.

**The review run ends.** The gate runs again from the default branch. Its checks cover that run's file, pull request, branch and head. It recomputes the critical areas from the default branch and from GitHub's own list of changed files; if that list, old file names included, reaches a critical area, two people must approve. A base that changed is treated as doubt, and the App's earlier count is never lowered.

**Reviews come in.** An approval followed by a request for changes from the same person is withdrawn, and a bot's approval is ignored.

**The gate reads approvals, then posts.** A few seconds separate these steps. Two gate runs for one head can overlap, and whichever posts last decides the check. In that window a dismissed approval may still be counted until the next review event, or a waiting check may land after the result.

**The next event arrives.** It sets the check right.